Two constraints face the teams that run a brand's digital experience when that experience is able to reason, according to Puneet Mehta, Netomi's Founder and CEO. Designing every variation ahead of time is not possible for them, and neither is handing frontier AI unlimited discretion over a global brand. Mehta said Netomi's answer was an interface in its ADX Studio product, powered by Claude, in which teams state business objectives in natural language. Netomi calls it Cortex.